**Q: My streaming response goes silent for a bit when Claude uses web search. Is my connection dropping?**

That gap is expected behavior. When you stream a Claude Messages API request that includes the web search tool, the search activity is delivered as events inside the same stream as Claude's text. Once Claude has sent its search query, the stream pauses while the search runs. The results then arrive as another event, and Claude continues with its answer and citations.

A quiet stretch right after the search query is therefore part of the normal sequence for a streamed web search turn. There is no separate channel to listen on for search activity, because the query and the results both come through the stream you already have open.